**My function keeps getting called with no arguments**

*So I dispatch to my weather function the moment a tool call shows up in the Claude Messages API stream, and it blows up on a missing `location`. Did Claude forget it?*

You're reading too early. The event that opens a `tool_use` block gives the call's `id` and the tool's `name`, but `input` is just `{}` there, as in this `claude-opus-5` example:

```sse
event: content_block_start
data: {"type":"content_block_start","index":1,"content_block":{"type":"tool_use","id":"toolu_01T1x1fJ34qAmk2tNTrN7Up6","name":"get_weather","input":{}}}
```

Save the `id` and `name`, then gather arguments from the `input_json_delta` events that follow. Each carries a `partial_json` string; join them and parse once `content_block_stop` arrives. Run the call only when the message's stop reason is `tool_use`.